**The `aws-external-anthropic.$AWS_REGION.api.aws` host**

`aws-external-anthropic.$AWS_REGION.api.aws` is the hostname that Claude Platform on AWS uses for the beta Update a Telemetry Destination operation. A telemetry destination is an OpenTelemetry (OTLP/HTTP) endpoint that receives an organization's exported spans. The AWS region is written into the hostname itself, and the destination's ID (`tdst_...`) ends the path:

```
https://aws-external-anthropic.$AWS_REGION.api.aws/v1/organizations/telemetry_destinations/$DESTINATION_ID
```

A POST to this URL changes the destination's settings, its state or the workspaces it covers.